**Still on `claude-sonnet-4-6` and `claude-haiku-4-5-20251001`. Must we upgrade to use Agent Skills?**

Neither needs replacing; both are supported. Agent Skills through the Claude API work with these models, grouped by family:

- Fable: `claude-fable-5-2`, `claude-fable-5-1`, `claude-fable-5`
- Mythos: `claude-mythos-5-2`, `claude-mythos-5-1`, `claude-mythos-5`, `claude-mythos-preview`
- Opus: `claude-opus-5-6`, `claude-opus-5-5`, `claude-opus-5`, `claude-opus-4-8`, `claude-opus-4-7`, `claude-opus-4-6`, `claude-opus-4-5-20251101`
- Sonnet: `claude-sonnet-5-6`, `claude-sonnet-5-5`, `claude-sonnet-5`, `claude-sonnet-4-6`
- Haiku: `claude-haiku-5-5`, `claude-haiku-4-5-20251001`

That makes 20 models in total. Whichever you choose, Skills require the code execution tool in the request's `tools` array, so the model must also be listed in that tool's API support section.